# Annotated trace: one streamed text reply from the Claude Messages API

Below is what a raw HTTP client such as cURL receives when the Claude Messages API streams a text reply as Server-Sent Events (SSE). Every event has two lines: `event:` with a name, then `data:` with JSON whose `type` field repeats that name.

```
event: message_start
data: {"type":"message_start","message":{"id":"msg_...","type":"message",...}}
```

The stream opens with the `message` object, which has an `id` like `msg_...` and `"type":"message"`.

```
event: content_block_start
data: {"type":"content_block_start","index":0,"content_block":{"type":"text","text":""}}
```

Next, a content block opens at `index` 0. Its `content_block` says that the block is text, and the `text` is still empty.

```
event: content_block_delta
data: {"type":"content_block_delta","index":0,"delta":{"type":"text_delta","text":"Hello"}}
```

The generated words come here, inside a `delta` of type `text_delta`. The `index` ties the words to the block that was opened above.

```
event: content_block_stop
data: {"type":"content_block_stop","index":0}
```

This event closes the block, and it identifies the block by the same `index`.

```
event: message_delta
data: {"type":"message_delta","delta":{"stop_reason":"end_turn"},"usage":{"output_tokens":12}}
```

Two facts about the whole message arrive at this point: the stop reason, here `end_turn`, under `delta`, and the output token count, here 12, under `usage`.

```
event: message_stop
data: {"type":"message_stop"}
```

With this event the stream is finished.

Read from top to bottom, the sequence is `message_start`, `content_block_start`, `content_block_delta`, `content_block_stop`, `message_delta`, `message_stop`. The three block events sit in the middle, between the event that opens the message and the two that report on it and end it.